**sentry-autofix: webhook delivery**

The sentry-autofix quickstart for Claude Managed Agents receives new issues through a Sentry internal integration. Create one under Settings > Developer Settings, subscribe it to the `issue` resource, and set its webhook URL to a tunnel that points at port 3000, where the host listens. Sentry signs each delivery with the integration's Client Secret, so copy that value to `SENTRY_CLIENT_SECRET` in `.env`.